Zero new drops for each fixed cause is the gate before the last step of moving a harness to preserved thinking on Claude API models such as Claude Fable 5.2 or Sonnet 5.5+. The fixes for history edits come first. A test slice of conversations is then replayed to confirm that those edits no longer cost thinking blocks. Only after that result, and with explicit approval, does one more standalone diff go in, choosing `"error"` or `"drop_block"` as the production value of `prefix_mismatch_behavior`.